**Same name, same protocol?**

*I followed a tutorial on async tools where my code had to report a call as still running and deliver its result afterwards. Should I build that into my Claude Managed Agents client?*

No. That pattern belongs to the Messages API, whose async tools are a different feature. There, your code tells the model that a call is still running and sends the result later.

Claude Managed Agents moves that job to the server. In a session created with `async_tools` set to `{"type": "enabled"}`, the server tells the model that a call is in progress, and the agent can keep working meanwhile. Each call gets at most one result, so your client sends the tool's real result once and leaves out any interim "still running" result.